**Temp directory `is not readable` in Claude Code**

This startup refusal on macOS and Linux means Claude Code can't read its private temp directory. The directory's mode may have been altered, or a component of the path denies search. Restore the permissions on the directory the error names, for example:

```bash
chmod 0700 /tmp/claude-501
```

Alternatively, remove that directory. Start Claude Code again after either step.